Client Restrictions Honored is part 6 of the Rebalance Rationale Memo template in Anthropic's Claude for Financial Advisors plugin for Claude Cowork. It lists the client restrictions that the rebalance respects, such as ESG (environmental, social and governance) screens, concentrated or legacy positions, lockups and others. When the client has no restrictions recorded, the entry states "none on file".